# Code review: summarizing a Get Compliance Group response in Python

A teammate wrote a helper that prints a summary of a group returned by the Claude API endpoint `GET /v1/compliance/groups/{group_id}`. The argument `group` is the parsed JSON body of a 200 response.

```python
def summarize(group):
    print(group["name"], "-", group["description"])
    print("Roles:", ", ".join(group["roles"]))
    print("Created on", group["created_at"][:10])
    print("Manual" if group["source_type"] == "manual" else "Synced")
```

**The first line is fine.** `name` and `description` are both strings, such as "Engineering Team" and "All members of the engineering organization".

**`roles` can be null.** The field holds the IDs of the roles assigned to the group, like `rbac_role_01SGBg3kEnZrdsVR2QmyJbvD`, and its type is an array of strings or null. Calling `join` on `None` raises an exception.

**The timestamps can be null too.** `created_at` (when the group was created) and `updated_at` (when it was last updated) are RFC 3339 date-time strings such as `2025-03-12T18:22:41.123456Z`, but either may come back null, and slicing `None` fails.

**`"manual"` is not a value of `source_type`.** That string tells how the group was created, and it is `direct` or `scim`. As written, the comparison never matches.

**Two fields are unused.** The body has seven fields: `id`, `created_at`, `description`, `name`, `roles`, `source_type` and `updated_at`. Printing `id` and `updated_at` makes the summary complete.

```python
def summarize(group):
    print(group["id"], group["name"], "-", group["description"])
    roles = group["roles"]
    print("Roles:", ", ".join(roles) if roles is not None else "null")
    print("Created:", group["created_at"] or "null")
    print("Updated:", group["updated_at"] or "null")
    print("Source type:", group["source_type"])
```